**Q: Our agent's stored memory can be written to by other people. Is it OK to include the initial copy in the first user message and be careful only with later edits?**

The initial copy needs the same care. Ask whether your user would expect Claude to trust that memory. If not, its text should reach Claude only inside a `tool_result` block, starting with the first version. The same test applies to files like an `AGENTS.md` or `CLAUDE.md` that others can edit.

The risk is indirect prompt injection: instructions planted in content that Claude reads. In Claude API requests, keep such text out of `role: "system"` messages and out of the text of user messages. In new conversations, keep it out of the top-level `system` prompt too.